**Q: Can my alerting script tell from the Compliance API response whether someone deleted our key or just switched it off?**

The message won't tell it. Both situations produce a 401 with type `authentication_error` and identical text:

```text
API key has been deactivated.
```

The difference matters for recovery. A disabled key comes back when you re-enable it, while a deleted key cannot be restored and has to be replaced with a new one. Have the alert send a person to find out which happened. A disabled Compliance Access Key is re-enabled in claude.ai under **Organization settings** > **API**, and a disabled Console Admin API key on the Admin keys page in the Claude Console. With Centralized Management, a parent organization owner re-enables a key that works across all organizations.